The final line of the eval script for a hiking-trail description writer is the only one that touches the disk. Until then, every graded Claude response lives in memory. A dropped remote session late in the run killed the process, and the output folder was empty although most trails had already been written and graded.

An eval runner for a Claude app should write each row as its case completes, not in one batch at the end. After grading a trail, the script adds that case's JSON object to `results.jsonl` straight away, so a crash mid-run doesn't cost the cases that already finished. The saved rows also support restarting: with resume idempotent at the (case, rep) key, which identifies one repetition of one case, the next run skips exactly what is already written.